**Auditing what follows tool results in a Claude Sonnet 5.5 harness**

List everything the harness places immediately after tool results: a token countdown, instructions or context added at each step, messages users send while a multistep turn is in progress. Each can lead Claude Sonnet 5.5 to suspect a legitimate message. The first two can appear on every single tool call, whereas an occasional one-turn reminder shows up much less, and its rate should be cut if suspicion appears anyway. This reaction is the prompt-injection misread, in which real input is taken for malicious instructions.